A platform engineer at a logistics firm left outbound traffic wide open while testing Claude Code sessions on company machines, and now needs to decide what to permit in production. He runs a self-hosted environment, the public beta on Team and Enterprise plans that executes cloud sessions on runners inside your network.

Outbound connections come from the runner and from the session child processes it spawns. He should restrict session-container egress to the hosts in the network requirements, such as `api.anthropic.com` and his git host, plus the specific internal services that sessions need to reach. Session code is model-directed and can attempt connections to arbitrary hosts, and the product can't verify or enforce the restriction, so he applies it at his own network boundary. Behind a self-hosted Agent Proxy, he would narrow egress further to the runner egress rule, which replaces that list of allowed hosts.